Spending on a self-hosted Claude Managed Agents session can land well above the limit that a client set. With dynamic workflows (beta), a script can have many agents working together, and every one that is running completes its in-progress model request after the limit is hit. For a small limit, the total can be several times the amount. The limit involved is the session budget, whose amount is stated in cents ("500" means $5).